Which Claude Opus versions would reuse an 1,800-token block of coaching instructions? A chess-training platform needs the answer before it compares running costs across versions, since every game review starts with that block.

The relevant feature is prompt caching, where a `cache_control` marker stores a repeated prompt prefix once it meets the model's minimum length:

| Model | Minimum prefix |
|---|---:|
| Claude Opus 5.6, Claude Opus 5.5, Claude Opus 5 | 512 tokens |
| Opus 4.8, Opus 4.1, Opus 4 | 1024 tokens |
| Opus 4.7 | 2048 tokens |
| Opus 4.6, Opus 4.5 | 4096 tokens |

The 512-token values should be checked against the prompt caching docs before anyone relies on them. At 1,800 tokens the block caches on the first two rows, and silently fails to cache on Opus 4.7, Opus 4.6 and Opus 4.5. Version order is a poor guide here: Opus 4.1 asks for less than the later Opus 4.5.